**`managed_settings.settings`**

`managed_settings.settings` is a JSON string holding the names and shape of a Claude Code session's resolved managed settings, with the values redacted. It is added to the `claude_code.managed_settings_resolved` OpenTelemetry event (v2.1.274 or later) when `OTEL_LOG_MANAGED_SETTINGS=1`, and is absent on `refused` events. Claude Code builds it from its settings schema, so a key the schema doesn't declare is left out. Managed settings with `apiKeyHelper`, two `env` variables, and a deny rule export as:

```json
{"apiKeyHelper":"[REDACTED]","env":{"HTTPS_PROXY":"[REDACTED]","CLAUDE_CODE_ENABLE_TELEMETRY":"[REDACTED]"},"permissions":{"deny":["Read([REDACTED])"]}}
```